One level of delegation is the rule for multiagent sessions in Claude Managed Agents (beta): a coordinator delegates to the agents on its roster, and none of those may have `multiagent` set. The platform enforces this instead of silently flattening the hierarchy. Rostering such an agent makes `agents.create()` or `agents.update()` fail with a validation error, whether the member's block has the type `multiagent_20261001` or the older `coordinator` type.